**Worked example: an invalid-email error body from `claude-opus-5-6`**

Request `req_2abc3def` arrived with a bad email address, and the goal is for Claude to write the JSON body that describes the failure. The Claude API feature for this is structured outputs: the request carries a JSON schema, and Claude's response follows it. The Anthropic Python SDK accepts the schema as a Pydantic `BaseModel` class.

```python
from pydantic import BaseModel

client = Anthropic()


class Payload(BaseModel):
    message: str


class APIError(BaseModel):
    code: str
    detail: str


class Metadata(BaseModel):
    request_id: str


class APIResponse(BaseModel):
    status: str
    data: Payload
    errors: list[APIError] | None = None
    metadata: Metadata


response = client.messages.parse(
    model="claude-opus-5-6",
    max_tokens=1024,
    output_format=APIResponse,
    messages=[
        {
            "role": "user",
            "content": "Write an API response: request req_2abc3def has an invalid email.",
        }
    ],
)

print(response.parsed_output)
```

Four classes are defined, but only `APIResponse` is handed to `output_format`. The other three take part because `APIResponse` uses them as field types.

Each piece of the scenario has a place in the schema. The request identifier belongs in `request_id` under `metadata`. The email problem fits an `APIError` entry, with a `code` string and a `detail` string. A summary fits `message` under `data`, and `status` is a plain string at the top level. The `errors` field is optional: it holds a list of `APIError` objects or `None`, and `None` is its default.

The method is `client.messages.parse`, called with the model, a `max_tokens` of 1024, the output class and the messages. The final line reads the parsed result from `response.parsed_output`.